A property-management company offers landlords an agent built on the Claude Agent SDK. Tomás, its backend developer, has been matching web server timestamps against telemetry by hand to guess which landlord triggered which tool call.

The Agent SDK has a direct route: inject end-user identity as OpenTelemetry resource attributes, which are values applied to every span, metric, and event the agent emits. Tomás sets the `OTEL_RESOURCE_ATTRIBUTES` environment variable on each `query()` call, through `ClaudeAgentOptions.env` in Python or `options.env` in TypeScript, with keys such as `enduser.id` and `tenant.id`. Tool calls and MCP activity then become attributable to the landlord who made the request.

One step is mandatory. `OTEL_RESOURCE_ATTRIBUTES` reserves commas, spaces, and equals signs, so a tenant ID like `Smith, Jones` must be percent-encoded before it is interpolated. Python's `urllib.parse.quote` and TypeScript's `encodeURIComponent` both do this.